To decide which fetched keys may be used on checkpoints from your Access Transparency transparency log, do the hashing yourself. Base64-decode each `public_key`, take its SHA-256, and look the result up in the Published key fingerprints table from Anthropic. Discard any key that has no match there, and any key whose algorithm your code does not handle. Carry the table's dates along with the keys you retain. This filtering of the verifier key set is the first step of a run against the beta log, which the Compliance API serves.